**I'm new to tool use with Claude and I printed a response to see what's inside. There's a friendly sentence and then some structured thing after it. What am I looking at?**

That is a multi-block assistant message, which the Claude API returns when Claude decides to use a tool. It typically has two parts, each aimed at a different reader.

The friendly sentence is the text block. It is human-readable text in which Claude explains what it is doing, for example "I can help you find out the current time. Let me find that information for you".

The structured part is the ToolUse block. It contains instructions for your code, namely which tool to call and what parameters to use. A text block plus a ToolUse block is the typical combination, and both sit in the message's `content` list.